No expiration date applies to the key that a program uses to manage members or read activity records in a Claude Enterprise organization. An administrator who created that key months ago doesn't have to renew it before a deadline. The credential with this behavior is the Enterprise Admin API key. It differs from the token with the `org:admin` scope that Claude Console organizations can use, which is short-lived. An Enterprise Admin API key can still be replaced with a newly created one, after which the old key is deleted.